Moving companies cannot quote a job with no location, yet a PHP quoting tool sometimes ends up with an empty list of stops, or stops written as loose strings, after Claude reads a customer's email. The developer has been retrying whenever the list looks wrong.

Structured outputs on Claude Platform can make both requirements part of the schema. In the Claude PHP SDK, one `#[Constrained]` attribute names the element class and forbids an empty array:

```php
class Address implements StructuredOutputModel { use StructuredOutputModelTrait; public string $street; }

class Quote implements StructuredOutputModel
{
    use StructuredOutputModelTrait;

    #[Constrained(itemClass: Address::class, minItems: 1)]
    public array $addresses;
}
```

`itemClass` tells the SDK that every item is a nested `Address` model, and `minItems: 1` requires at least one. Both arguments travel in the schema, and the API enforces them. Only 0 and 1 are accepted for `minItems`, so it cannot demand both an origin and a destination.